# Worked example: a reproducible Claude Code container for several repositories

Priya maintains dev containers for three repositories, used locally and in GitHub Codespaces. Each container's `remoteUser` is `node`.

**A fixed version.** Because the Claude Code Dev Container Feature installs the latest release every time, she skips it. Her Dockerfile runs `npm install -g @anthropic-ai/claude-code@X.Y.Z`, with her chosen version in place of `X.Y.Z`, and `containerEnv` sets `DISABLE_AUTOUPDATER` to `1`.

**Separate state per project.** One volume name would be shared by all three repositories. She adds the `${devcontainerId}` variable to the source name, as the reference configuration in `anthropics/claude-code` does.

**A bug after the first rebuild.** The volume was mounted, but Claude Code ran first-launch setup again. `CLAUDE_CONFIG_DIR` was missing, so `~/.claude.json` had stayed in the home directory and was discarded along with its record of completed setup. Setting the variable to the mount path resolved it:

```json
"mounts": [
  "source=claude-code-config-${devcontainerId},target=/home/node/.claude,type=volume"
],
"containerEnv": {
  "CLAUDE_CONFIG_DIR": "/home/node/.claude",
  "DISABLE_AUTOUPDATER": "1"
}
```

**Shared MCP servers.** One repository uses a local stdio server and a remote server. She defines both at project scope in `.mcp.json` at the repository root, so they are checked in with the container configuration. The stdio server's binary is installed in the Dockerfile, and the remote server's domain goes on the network allowlist.

**Authentication across codespaces.** She runs `claude setup-token` and stores the result as a Codespaces secret named `CLAUDE_CODE_OAUTH_TOKEN`; a colleague stores `ANTHROPIC_API_KEY` instead. Codespaces makes secrets available in the container as environment variables automatically.